Because a client may want to change the tone or the terms of a process letter, the client should review and approve it before it goes out. Where the letter contains representations or commitments, coordination with legal is called for too. This advice on sell-side M&A correspondence appears in process-letter, a skill included in the Investment Banking plugin of Anthropic's anthropics/financial-services repository.